If a value set through a Swagger Core (OpenAPI 3) annotation like `@Schema` doesn't appear in the structured outputs JSON schema that the Claude Java SDK generates from your class, check whether a Jackson annotation sets that same schema field. The two annotation libraries can be used together on schema classes, and a conflict over one schema field is resolved in favor of Jackson.